**We issue the server certificate for our Claude Enterprise MCP tunnel ourselves, and it's time for a new CA. I was thinking of reusing the root that signs our other internal services. Does that work, or what should I create?**

Make a new certificate authority (CA) and dedicate it to the tunnel instead of sharing it with other services. When you replace the CA of a server certificate that you supplied, you create the CA in your own certificate system. It is a self-signed root CA, and it must meet all of the tunnel's CA certificate requirements, so check those before creating it. Save its certificate under the name `ca.crt` and keep it in a new directory. You use that file later to check the renewed server certificate.